Helm has just reported success at a car-wash chain, where shift-scheduling agents run on self-hosted Claude Managed Agents in Google Kubernetes Engine (GKE). The developer starts looking up pod names so he can bounce the running processes individually.

One command covers it. In the move from the Agent Sandbox `v1alpha1` API to `v1beta1`, the sandbox chart's `helm upgrade` is followed by a rollout restart with no deployment name:

```bash
helm upgrade cma kubernetes/chart --namespace cma -f cma-values.yaml --wait
kubectl -n cma rollout restart deployment
```

The second line restarts the dispatcher, which polls the server for work and gives each session its own sandbox pod, along with any egress gateway in that namespace. An environment in a namespace other than `cma` uses its own name. The move continues to its next step only after the upgrade succeeds.